Managing groups in a Claude Enterprise organization, including their membership, is possible by API, and so is reading the organization's custom roles. Anthropic's changelog entry of July 14, 2026 lists these as "Groups: manage groups and who belongs to them" and "Custom roles: read them". They are beta features of the Admin API, and requests for them must carry the `anthropic-beta: ce-user-management-2026-07-13` header.